Developers who want to work through hands-on workshops, watch live demos of new capabilities, and talk with the teams that build Claude are the people Anthropic invites to a day-long program. That program is repeated across several cities as a series of developer events, and Anthropic, its host, calls the series Code with Claude.